`anthropic.Anthropic()`, called with no arguments in the Anthropic Python SDK, builds a client that resolves its credentials from the environment. Three sources are supported: the `ANTHROPIC_API_KEY` variable, the `ANTHROPIC_AUTH_TOKEN` variable, or a profile created by running `ant auth login` with the `ant` CLI. For local development, including work on Claude Managed Agents, this default form is preferred over hardcoding a key.

```python
import anthropic

client = anthropic.Anthropic()
```